**`tm_options`: settings of the threat-modeling agent**

`tm_options` is the `ClaudeAgentOptions` object that configures the threat-modeling agent in the Claude Cookbook vulnerability detection agent (April 22, 2026), written for the Python Claude Agent SDK:

```python
MODEL_NAME = "claude-opus-4-7"

tm_options = ClaudeAgentOptions(
    model=MODEL_NAME,
    cwd=str(TARGET_DIR),
    system_prompt={"type": "preset", "preset": "claude_code", "append": ENGAGEMENT_CONTEXT},
    allowed_tools=["Read", "Write", "Edit"],
    disallowed_tools=["Bash"],
    permission_mode="acceptEdits",
)
```

`TARGET_DIR` is the directory holding the C code under assessment, and `ENGAGEMENT_CONTEXT` is a text block recording the scope of the authorized assessment. The six arguments set the model, working directory, system prompt, tool lists and permission mode.